**Q: I keep hearing from people who say Claude Cowork saves them huge amounts of time, and I'm only getting "useful" out of it. Is there some hidden feature I haven't switched on?**

No. Anthropic's Claude Cowork Product Guide says the people who get the most out of Claude Cowork aren't using a secret feature. It credits three habits. They front-load context, meaning they give Claude Cowork the background it needs at the start. They are specific about what they want. And they know when to stop and hand off, for example passing production code across a repo to Claude Code. The guide presents these practices as what separates "useful" from "I can't believe how much time this saves me."